**`BetaRefusalFallbackMiddleware`**

`BetaRefusalFallbackMiddleware` is the client-side alternative to the Claude API's beta server-side `fallbacks` parameter, which retries a refused request on another model. It is registered on the SDK client, for example the Anthropic Python SDK client. Use it where the server-side parameter cannot be relied on: `fallbacks` is unavailable on Amazon Bedrock, Vertex AI and Microsoft Foundry, and Anthropic's documentation does not list it for Claude Platform on AWS.